Suppose `ANTHROPIC_API_KEY` is set in your shell and Claude Code exits at startup because the machine's administrator requires the Claude apps gateway. Unset the variable, or switch to a shell that doesn't have it, then run `claude` and sign in using `/login`. For other credentials the removal step differs, so read the end of what Claude Code printed. That text identifies the configured credential, its location and how to remove it, and it begins `Administrator policy requires a Cloud gateway sign-in on this machine`.